**Sharing limits on the self-hosted Agent Proxy's AWS identity**

In Claude Code, the self-hosted Agent Proxy can have its own AWS identity and sign sessions' requests with it. The sharing limit for that identity lists actions it should not be allowed to take: setting resource policies, setting object ACLs, sharing resources, and exporting data. It should also have no permission to change or bypass S3 Object Lock retention and legal hold settings. Apply these limits before you add the `identity: aws_credentials` entry to the proxy's secrets file.